When `docker compose up --build -d` fails while starting an old release of self-hosted Claude Managed Agents, the next command is `docker compose logs`. On Kubernetes the equivalent check is the migration job's log, read while Helm waits. In both cases one phrase settles the matter: the redeploy is abandoned, the remaining redeploy steps are skipped, and the database backup is restored. Kubernetes operators let Helm fail first. The phrase to search for is `cannot downgrade`.